**Write schedule for `credentials/customer.json`**

`credentials/customer.json` is the file from which a client in a Linked billing agent sandbox reads the customer's access token. It is written first before the agent starts, and then again right after each refresh that your back end performs. A running Anthropic SDK client picks up every new token from the file, so the agent doesn't have to be restarted. Linked billing is a feature of Claude Platform OAuth, currently a Beta Service.